**Q: I'm lining up the curl calls for updating a telemetry destination on the Claude API, on AWS and on Google Cloud. Is there an Anthropic header that only one of them sends?**

There is one: `anthropic-workspace-id`. The Claude Platform on AWS request includes it, filled from an environment variable:

```bash
-H "anthropic-workspace-id: $ANTHROPIC_AWS_WORKSPACE_ID"
```

Anthropic's curl examples for the same endpoint, POST `/v1/organizations/telemetry_destinations/{destination_id}`, on the direct Claude API and on Google Cloud (Anthropic managed) don't include that header. If you adapt one of those commands for AWS, add this line along with the SigV4 signing options and the session token header.

Changing which workspaces the destination covers is done with a body parameter, `workspaces`, which holds the new workspace scope.